Viktor, a QA engineer, is writing a specialized test-triage helper for Claude Code and keeps guessing at option names. He also plans to distribute the helper in a plugin later.

His helper is a subagent, defined in `agents/*.md` with YAML frontmatter at the top of the file. It accepts `name`, `description`, `tools`, `disallowedTools`, `model`, `permissionMode`, `maxTurns`, `autoCompactWindow`, `skills`, `mcpServers`, `hooks`, `memory`, `background`, `effort`, `isolation`, `color`, `initialPrompt`, `omitClaudeMd` and `experimental`. The multi-word names are camelCase, as in `disallowedTools`, unlike the hyphenated `disallowed-tools` that skills use.

The plugin plan comes with a limit: agents shipped in a plugin honor only a subset of these fields. Before packaging the helper, Viktor should check that each field he relies on is among those honored.